**Logging or retrying after auto mode denies a tool call**

After auto mode denies a tool call, a TypeScript application built on the Claude Agent SDK can record the denial or let the model know that a retry is allowed. If the denial came with no classifier verdict, the hook callback still runs, but `retry: true` is ignored by Claude Code. The event behind this behavior is `PermissionDenied`, which the Python SDK doesn't provide.